Three or more runs of the same task set is a common way to put an error bar on an eval, and any gap narrower than the spread between runs carries no meaning. As a rough rule, a pass-rate gap deserves action only once it reaches several multiples of the run-to-run standard deviation. A noise floor larger than the difference the user cares about should be flagged before sweeping the eval across models and settings. These points come from the checks on multiple trials and statistical power in the audit checklist of the eval-audit-and-sweep skill, from Anthropic's "Picking the Right Model" workshop.